**Signs that one cache marker no longer covers a Claude prompt**

Content with two update schedules is one sign: instructions edited rarely and retrieved RAG context swapped every day are better cached apart. Conversation growth is another, because a marker that ends up 20 or more blocks beyond the most recent cache write puts the earlier entry out of the lookback window. The remaining sign is a need to decide exactly what is cached in order to optimize cost. These three are the only reasons for a Claude Messages API request to use more than one `cache_control` breakpoint.